**Q: For StockPilot's daily low-stock check across lots of products, I assume the agent should run one batch script instead of calling a tool per SKU. Correct?**

Correct. For sweeps that need days-of-cover for many SKUs at once, such as the daily low-stock check, the `forecasting` skill in Anthropic's StockPilot workshop says not to loop tool calls and to run the batch script:

```bash
python .claude/skills/forecasting/batch_days_of_cover.py 20
```

That command returns the 20 most urgent SKUs as JSON, ranked by days-of-cover. The skill notes that it replaces the 100+ `get_stock_level` / `get_sales_velocity` calls that the original StockPilot agent made on F1, one of the workshop's 12 eval tasks.